Developers want to work without interruptions, yet an agent running commands needs some check against harmful actions. Anthropic's attempt to balance these two aims in Claude Code is to stop showing permission prompts and have a classifier examine each tool call. The classifier targets anything irreversible, destructive, or aimed outside the user's environment and blocks it. Anthropic calls this way of running Claude Code auto mode.